Most of Jonas's developers get plugin recommendations from the company marketplace in Claude Code, but two don't. On one laptop the marketplace was never added. On the other, a developer registered a personal fork under the company marketplace's name.

Both results are expected. Listing a name in `pluginSuggestionMarketplaces` in managed settings allowlists it for suggestions, but Claude Code also checks each machine. Where the marketplace isn't registered, no suggestions from it appear. Where the allowlisted name is registered from a different source than the declared one, they don't appear either. This check exists so that an unrelated source can't borrow an allowlisted name and have its plugins recommended across the organization.

Jonas needs the marketplace registered on both machines from the source declared in managed settings, whether that declaration sits in `extraKnownMarketplaces` or `strictKnownMarketplaces`.